Tasked with letting Claude inspect small text in app screenshots, a QA engineer wonders which parts of the job he has to write himself and what Claude will send him.

The Claude Cookbook zoom tool answers this. It is a self-contained tool that the developer implements, shown in a Python notebook that uses claude-fable-5. When Claude wants a closer look, it calls the tool with four absolute pixel coordinates that mark a region:

```
zoom(x1, y1, x2, y2)
```

His own `handle_zoom()` implementation does the rest. It crops that region from the full-resolution original screenshot and returns a magnified crop that fills the image budget, which is the limit on pixels and visual tokens that each model allows per image. The inputs are absolute pixels because Claude works best with them, and Anthropic recommends against normalized 0–1 coordinates.